**The `Messages` field of `anthropic.MessageNewParams`**

`Messages` is the field of `anthropic.MessageNewParams` that carries the messages of a Claude API request in the Anthropic SDK for Go. Its type is a slice of `anthropic.MessageParam`. Two helper functions build a user text message for that slice: `anthropic.NewTextBlock("...")` creates a block from a string, and `anthropic.NewUserMessage(...)` wraps the block.

```go
params := anthropic.MessageNewParams{
	MaxTokens: 1024,
	Messages: []anthropic.MessageParam{
		anthropic.NewUserMessage(anthropic.NewTextBlock("What is a quaternion?")),
	},
	Model: anthropic.ModelClaudeOpus5_6,
}
```